**A colleague says a commerce agent should be built for a prompt cache hit rate above 90% from day one. Is that right?**

That matches the advice in Anthropic's commerce agents guide of September 2, 2026. Its authors, Ali Shazal and Matthew Koen, report that the best commerce deployments they had seen ran at 90–99% cache hit rates, and they recommend designing for that range from the start. The figure describes the best deployments in their experience. They also observed a speed benefit: reading cached tokens was around 1.5 to 2x faster at ~100k tokens, and the gain scaled relatively linearly as the number of tokens grew.